Knowledge of a specific patent changes a company's position: continuing with the product afterwards, with no further review by counsel, can support a finding of willful infringement and enhanced damages under § 284. Because a freedom-to-operate triage can create that knowledge by naming patents, patent counsel should document how the company proceeds. For this reason `fto-triage`, a skill in the ip-legal plugin of Anthropic's claude-for-legal repository, directs Claude always to include a willfulness flag.